**The beta tool runner's `thread` option**

`thread` is a creation option of the beta tool runner in SDK releases that ship the message thread helper, including Python `anthropic` 2.2.0 and TypeScript `@anthropic-ai/sdk` 1.2.0 or later. Setting it to false turns off the message thread (beta, Claude Messages API) that the runner uses by default on platforms supporting threads. The option is useful because a thread doesn't allow `system` or `tools` to change between turns. Code that changes them mid-run either turns the thread off or creates a new runner, and so a new thread, for the change.

```python
tool_runner(..., thread=False)
```

```typescript
toolRunner({ ..., thread: false })
```